Fullstory is a plugin listed in the Claude plugin marketplace on claude.com. Its job is to connect Claude to Fullstory, and once that link is in place, Claude can query three kinds of material held there: behavioral analytics, session replays, and customer experience insights. The marketplace listing for the plugin carries the name of the service it connects to.